Kenji maintains a cleanup script for a product team whose Zoom account has filled up with old demo recordings. He needs the request that removes one of these short videos, and he cannot find it among the operations tagged Clips.

It is filed elsewhere. In the Clips reference of the partner-built Zoom plugin for Claude, deletion is the one operation under the Single tag:

```
DELETE /clips/{clipId}   DeleteClip
```

The summary reads "Delete a clip(soft delete)", so the Zoom Clips API describes this operation as a soft delete. The path is the same one used by `GET /clips/{clipId}` (`GetClipById`), and only the HTTP method differs, so Kenji's script has to send DELETE with the clip's identifier in place of `{clipId}`. Scope names are defined per operation, and he should read the Zoom API Hub page for `DeleteClip` to find the exact ones.